Version v0.3.354 of the TypeScript Agent SDK is the minimum for importing the alpha functions for session forks, Remote Control and usage stats from the entry intended for bundled applications. Two other exports have lower minimums there: v0.3.326 for `getSessionInfo()` and v0.3.314 for `prewarm()`, which is alpha. All three thresholds are higher than the v0.3.282 needed for that entry itself, `@anthropic-ai/claude-agent-sdk/core`.